**Q: My CLAUDE.md has grown huge. It's full of long step-by-step procedures that I need maybe once a week. Is there a better place for that stuff in Claude Code?**

Yes, move those procedures into skills. CLAUDE.md loads into every conversation, so a long procedure stored there takes up context even when it has nothing to do with the work. A skill's instructions load on demand, when Claude matches your request to that skill.

Skills beat CLAUDE.md in three cases: task-specific expertise, knowledge that is only relevant sometimes, and detailed procedures that would clutter every conversation. Your weekly procedures match the last two. Keep CLAUDE.md for project-wide standards, constraints, framework preferences and coding style.